**Q: Where does the `supplier-quote-request` skill get its list of suppliers to ask, and can a vendor we haven't approved show up on it?**

Step 8 of this skill in Anthropic's Claude for Manufacturing plugin draws candidates from three places. The first is the `### Approved suppliers` table in `## Plant context`, matched on the commodity with the match stated. The second is ERP vendors that fit the commodity, and the third is the incumbent supplier, included for comparison. Each candidate is shown with its requalification path.

A vendor outside the approved table can appear, but it is listed as "not confirmed approved." Claude is told to read the skill's `reference/supplier-loop.md` file at this step.